A maintainer who has just inherited an old open-source project has two wishes. He wants an agent to carry a bug report all the way to merged code even when a build fails midway, and he wants it to learn a repository nobody on the team knows well. Two Claude Managed Agents tutorials match these wishes.

CMA_orchestrate_issue_to_pr teaches multi-turn steering along the chain issue → fix → PR → CI → review → merge, with mid-chain recovery. CMA_explore_unfamiliar_codebase teaches grounding in a codebase, and it shows how to add resources to a session that is already running, using `sessions.resources.add`. The example bank of the launch-your-agent skill lists both among Anthropic's guided tutorials, which are Python notebooks in the managed_agents/ folder of anthropics/claude-cookbooks.